**Four Plintify skills across the stages of an Italian building project**

Plintify, a plugin for Claude devoted to Italian construction documentation, has skills that belong to different moments of a project. The stages below follow its marketplace listing's description of each skill.

**Working from the project papers.** The `computo` skill supplies the method of the computista, the quantity surveyor. It is used to write a computo metrico (bill of quantities) or a computo metrico estimativo, and it draws on the project's reports, capitolato (specifications), lists, drawing sheets in PDF and extracted DWG drawings.

**Scheduling the works.** With the `cronoprogramma` skill, the works schedule is built the way a designer or a contractor builds it. Durations come from labour. The unit is the uomo-giorno, or man-day, and the number of man-days equals the amount multiplied by the labour incidence, divided by the worker's daily cost.

**While works are in progress.** New prices that are set in corso d'opera, during the works, fall to the `nuovi-prezzi` skill. Each new price is analysed from elementary prices, each with its source, together with overheads (spese generali), profit (utile) and any discount (ribasso). The skill also covers the draft of the verbale di concordamento, the agreement report.

**Closing the site.** At the end comes `chiusura-cantiere`, which covers the site closure checklist as the works director (direttore dei lavori) and the contractor keep it. The list has one row per document. Examples of those documents are the agibilità with its attachments and the declarations of conformity for the impianti, the building systems.